The Inspector V2 Working Group charter is the governing document for a Working Group of the Model Context Protocol (MCP) community that is building Inspector V2, a new web-based MCP inspector redesigned for maintainability and reliability. The charter defines seven success criteria and assigns each one a deadline. Two fall at the end of Q1, four at the end of Q2 and one at the end of Q3. The Q3 item, running Inspector Core on MCP TypeScript SDK V2, depends on the TypeScript SDK Working Group's delivery schedule.